**Settings-file edits refused in every Claude Code permission mode**

If Claude tries to change a settings file with the `Edit`, `Write`, or `NotebookEdit` tool and Claude Code refuses regardless of permission mode, a specific setting can explain it. Switching modes does not help in that case, because the block covers all of them, `bypassPermissions` included. The setting responsible is `permissions.blockWritesOutsideWorkingDirectories`, and those three tools can't write to settings files for as long as it stays on.